What information has to be recorded about a single blank on a printed-style form? Priya, who coordinates volunteers for a film festival, asked this while preparing a sign-up sheet that has no typeable fields.

FORMS.md, part of the PDF skill in the research-agent demo of Anthropic's `claude-agent-sdk-demos` repository, answers it through the `fields.json` format. Every entry in its `form_fields` list carries six keys: `page_number`, `description`, `field_label`, `label_bounding_box`, `entry_bounding_box` and `entry_text`. Together they say which page the field is on, what it is for, what its label reads, where the label sits, where the answer goes and what the answer is.

```
{
  "page_number": 1,
  "description": "The user's last name should be entered here",
  "field_label": "Last name",
  "label_bounding_box": [30, 125, 95, 142],
  "entry_bounding_box": [100, 125, 280, 142],
  "entry_text": {
    "text": "Johnson"
  }
}
```